An output file that is missing right after the transcription cell completes is not a sign of failure in the Claude Cookbook's April 10, 2024 Python notebook that combines Deepgram and Claude. A short lag before the JSON lands in the content directory is expected, and waiting a few moments resolves it. The cell serializes Deepgram's response with an indent of 4 and writes it to the path in `TRANSCRIPT_FILE`:

```python
with open(TRANSCRIPT_FILE, "w") as transcript_file:
    transcript_file.write(response.to_json(indent=4))
```

That path, and the file to look for, is `transcript.json`.